**Briefing: the Get Skill Usage endpoint in the Claude API**

Anthropic's Claude API includes a beta group of organization analytics endpoints, and one of them reports on skills. The operation is named "Get Skill Usage". It appears on the Skills page of the beta organization analytics reference at `https://platform.claude.com/docs/en/api/beta/organization/analytics/skills`.

A client calls it with the HTTP GET method at this path:

```
GET /v1/organizations/analytics/skills
```

Three properties define what the call returns.

*Granularity.* Usage is reported per skill. The figures are broken out skill by skill, which lets a reader see each skill's usage separately.

*Time window.* The report covers a given day. The endpoint's own description reads: "Get per-skill usage for a given day, with cursor-based pagination."

*Delivery.* Results use cursor-based pagination. In this style of paging, a long result set arrives in portions, and a cursor marks the position from which the next portion continues.

The path places the operation under `organizations` and then `analytics`, with `skills` as the final segment. Get Skill Usage is documented as part of the beta API.